Product concentration, in the growth-pulse skill of Anthropic's small-business plugin, rates the top product's share of revenue. The default status is green under 30%, yellow at 30% to 50%, and red above 50%. At the red level, the skill tells Claude to name the product, "because the whole trend is really that one product". These cutoffs are small-business defaults and should be tuned to the owner's actual targets.